**I'm new to Chatway and want WhatsApp and Instagram messages to arrive in the same inbox. Can Claude's Chatway plugin help me set that up?**

There is a skill for this. `chatway-connect-channels`, part of the Shopify Customer Support by Chatway plugin in the Claude marketplace, connects four channels to a Chatway inbox: WhatsApp Business, Facebook Messenger, Instagram and email. The WhatsApp channel it names is WhatsApp Business specifically. According to its description, the skill checks which channels you already have connected and explains what each channel requires. Both of the channels you mention are on its list, with Messenger and email available as well.